Case law, statutes, and legal commentary are three kinds of material that Claude can analyze quickly and in large volumes. From them it can identify relevant precedents, extract key legal principles, and summarize complex legal arguments. The research process can speed up significantly as a result, leaving legal professionals free to concentrate on higher-level analysis and strategy development.